Seeing the newest messages of a remote session first requires an explicit request, since the Claude Enterprise Compliance API sends a transcript in oldest-first order unless told otherwise. Add `order=desc` to flip it. A default page holds up to 100 messages, and you can ask for as many as 1,000 through `limit`. Moving between pages works as it does when listing remote sessions: the messages endpoint uses `page` and `next_page`.